**`ActionsManager.executeAction(instanceId, context)`**

`executeAction` runs one action instance in the email-agent demo of anthropics/claude-agent-sdk-demos (Actions Specification v2, TypeScript). An instance is a template filled in with parameters by the agent. The method finds the instance by `instanceId`, finds its template through `instance.templateId`, writes `Executing action: <label>` with `context.log`, and calls the template's handler with the instance's params and the `ActionContext`. It returns a `Promise<ActionResult>`.

```typescript
context.log(`Executing action: ${instance.label}`);
result = await template.handler(instance.params, context);
```